**Q: How can I tell whether a Bundle is attached to a channel or to a whole Slack workspace when I read it through Terraform?**

Check the read-only `type` attribute of the `anthropic_beta_claude_tag_bundle_target` data source in the Anthropic Terraform provider (`anthropics/anthropic`). It is a String with two available values: "slack_channel" and "slack_workspace". These match the two things the data source can represent, which are one Bundle attached to one Slack channel or one Bundle attached to one Slack workspace.

```hcl
data "anthropic_beta_claude_tag_bundle_target" "example" {
  bundle_id = "capp_..."
  target_id = "btgt_..."
}

output "target_type" {
  value = data.anthropic_beta_claude_tag_bundle_target.example.type
}
```

The data source's documentation notes that more types of target can be added beyond these two.